**Passed on the Security posture page, `failed` in the API**

The Security posture page and the Claude Compliance API security posture response can disagree about an automatic control: the page says Passed, while the response returns `failed` for both `status` and `rating`, with a `null` `attestation`. This happens when the automatic check fails and a certain attestation is in effect. The status is `failed` even if the check would normally report `review`. No such mismatch arises when the check passes, since the check's status and a `passed` rating apply. The attestation involved, never shown on automatic controls, has the value Completed.